Can an Enterprise admin make a pipeline the only thing that alters which GitHub repositories Claude uses from Slack? Not for the lists on a Claude Tag Bundle. Someone working in claude.ai can edit them, and that remains true after the organization chooses to limit manual changes. The lists in question are `repositories`, for write access, and `read_only_repositories`, for read-only access, and they can't be locked. A pipeline reads and replaces them with the Claude Tag API, a beta that only Claude Enterprise organizations can use.